**Q: If I use the all-in-one label transfer function from the bio-research plugin's scvi-tools skill, I just get my annotated query data back, right?**

You get three objects, not one. The complete pipeline in the skill's label transfer reference, in Anthropic's knowledge-work-plugins repository, is a function called `transfer_labels`. It moves cell type labels from annotated reference data to unannotated query data and returns the annotated query AnnData, the reference scANVI model and the query scANVI model. Its signature is `transfer_labels(adata_ref, adata_query, cell_type_key="cell_type", batch_key=None, n_top_genes=3000, confidence_threshold=0.5)`, so unpack all three results when you call it:

```python
adata_annotated, ref_model, query_model = transfer_labels(
    adata_ref,
    adata_query,
    cell_type_key="cell_type"
)
```